**`pres.layout` in `pptxgenjs`**

`pres.layout` sets the canvas in `pptxgenjs`, the library used to create decks in Anthropic's `pptx` skill (anthropics/skills on GitHub), and the skill says to set it before adding slides. The default is `LAYOUT_16x9`, which measures 10" × 5.625" and is not 13.3" wide. `LAYOUT_WIDE` is the one that measures 13.3" × 7.5". Coordinates past the edge are written, not clamped, so a shape placed there just isn't on the slide.